**Comparing the three skills in the Apollo plugin for Claude**

The Apollo plugin, which links Claude to Apollo.io, has three skills that differ in what they start from, what work they do and what they hand back. The descriptions below follow the plugin's marketplace listing.

| Skill | Starting point | What Apollo does | Result |
|---|---|---|---|
| Contact enrichment | A name, an email or a LinkedIn URL | Looks up the contact, including fuzzy lookups where an exact match isn't available | A full contact card with email, phone, title, location and company details, in seconds by the listing's account |
| ICP-driven prospecting | An ideal customer profile (ICP) described in plain English | Searches for matching companies, bulk-enriches firmographic data, finds decision-makers | A ranked lead table with ICP fit scores |
| One-shot sequence loading | A request to find contacts and enroll them in a sequence | Finds, enriches and deduplicates the contacts, then bulk-loads them | Contacts loaded into the user's outreach sequence, with a full enrollment summary before and after enrollment |

Enrichment, the filling in of missing details, runs through all three skills but at different scales. The contact skill applies it to one person. Prospecting applies it in bulk to firmographic data, meaning facts about companies, before it looks for the decision-makers. Sequence loading enriches the contacts it has found and then removes duplicates before enrolling them.

The outputs differ as well. Contact enrichment ends in a card and prospecting ends in a scored, ranked table, while sequence loading goes further and places contacts into an outreach sequence.